**Q: I teach middle school and my principal asked me to run AI training for the staff. Does Anthropic have anything for that?**

Yes. Look at AI Fluency for pK-12 Train the Trainer, a Claude Academy course. It prepares pK–12 educators to lead AI fluency training for their colleagues, which matches what your principal is asking of you. The course treats you as the future facilitator: it gets you ready to run a workshop for other educators. Its stated purpose is to let educators lead this transition in their own schools and districts, on their own terms, while staying true to educators' mission and values.